Customers are complaining that paying for orders feels slow, and a junior engineer on call needs to check the numbers. He knows what he wants to ask but has not yet learned the query syntax for the monitoring system.

Grafana offers an intelligent assistant, powered by Claude, that lets people explore observability data, meaning the data that shows how systems are running, in natural language. Anthropic's guide "Building effective AI agents" describes it as serving teams at all skill levels, from CTOs to junior engineers.

The engineer can type a plain question such as "What's the request latency for my checkout service?" Claude then automatically finds the relevant metrics and constructs the appropriate PromQL and LogQL queries, the query languages used to retrieve that data, so he does not have to write them by hand.